Each request to a Managed Agents endpoint has to opt in to the beta, and who supplies the opt-in depends on the client. The SDK does it automatically, and so does the `ant` command-line tool. Hand-written HTTP is the case where the developer writes the line, unless the called feature's own documentation page specifies different header instructions, which then take precedence. For Claude Managed Agents (beta), the standard line is:

```http
anthropic-beta: managed-agents-2026-04-01
```